**Deciding severity in a CI summary of validation results**

*I want red/yellow output from marketplace validation without maintaining a giant lookup table of codes. Possible?*

Yes. Classify by position in the report. Codes from the Claude Enterprise Plugins API are stable, new ones might be added, and the field holding a code tells you how to treat one you don't recognize:

* `manifest_error_code`: the content could not be validated.
* `error_code` on a `plugin_errors` entry: a synchronization would skip that plugin.
* `error_code` on a warning: validation found no reason to skip the plugin.

Print the `error` text alongside the code for each skipped plugin. With several problems, `error_code` belongs to the first one only, while `error` joins all of their messages.